**We mark jobs "done" in our database when the Claude Managed Agents stream stops yielding events. Some jobs marked done turn out to be half-finished. Which signal should we use instead?**

The end of the SSE stream tells you nothing about the turn. A stream from `client.beta.sessions.events.stream(session.id)` in the TypeScript SDK can fail, and it can also close cleanly while the agent is mid-turn. Only two events mean the turn is over: `session.status_terminated`, or `session.status_idle` whose `stop_reason.type` is anything except `requires_action` (the value meaning the session is waiting on you).

```typescript
let turnOver = false;
for await (const event of stream) {
  if (event.type === "session.status_terminated") turnOver = true;
  if (event.type === "session.status_idle" && event.stop_reason.type !== "requires_action") turnOver = true;
  if (turnOver) break;
}
```

Write "done" only when `turnOver` is true. After an error or an early close, reconnect and keep reading.